The string `claude-haiku-4-5` plays a different role depending on the platform. On the Claude API it is a convenience alias, and it resolves to the pinned snapshot of Claude Haiku 4.5:

```
claude-haiku-4-5  ->  claude-haiku-4-5-20251001
```

On Microsoft Foundry and on Claude Platform on AWS, the same undated string is the model ID itself for Claude Haiku 4.5.